How many lines does a Gradle build file need before a Java service can reach Claude through Azure? The developer of a school-cafeteria menu planner guesses one, the artifact with the Azure product's name in it.

The answer is two. A Java project that calls Claude in Microsoft Foundry depends on the core Anthropic Java SDK and on the Foundry artifact, both from the group `com.anthropic`:

```kotlin
implementation("com.anthropic:anthropic-java:3.27.0")
implementation("com.anthropic:anthropic-java-foundry:3.27.0")
```

Should the project switch to Maven, the coordinates carry over unchanged. It declares two `<dependency>` entries with `groupId` `com.anthropic`, the artifact IDs `anthropic-java` and `anthropic-java-foundry`, and version `3.27.0` on each. Microsoft Entra ID authentication adds a third dependency, the Azure Identity library `com.azure:azure-identity`.